**Where a project-specific skill belongs**

Suppose a Claude Code skill refers to how one codebase is laid out, describes a workflow that only that project follows, or captures the coding standards of the team working on it. All three cases are well served by keeping the skill alongside the code and letting the team receive it through Git. The method is to commit the skill to the repository under `.claude/skills`.